At a fintech startup, a platform engineer is drafting the minimum security checklist for the company's first AI agent. She has moved several items, including tokens that expire quickly, to a list marked "later", assuming that they belong to more mature teams.

Anthropic's guide "Zero Trust for AI Agents" would put them back on the first list. The guide has a three-tier framework whose starting level is the Foundation tier, and it says that the Foundation floor has been raised in response to AI-accelerated offense. Four controls are named: short-lived tokens, cryptographically rooted identity, identity-based isolation, and automated first-pass triage. In the guide's words, these "are now entry requirements, not aspirations." To meet Foundation as the guide defines it, her checklist has to include all four rather than deferring them to a higher tier.